**Briefing: Tools and Data in Lukka Prediction Markets Data MCP**

**What it is.** Lukka Prediction Markets Data MCP appears in the Claude marketplace as a connector that supplies Claude with prediction market intelligence. Data is normalized across several venues, Kalshi and Polymarket included, and covers discovery of markets, their classification, pricing, open interest and volume.

**Who provides it.** Lukka serves institutional clients as a digital-asset data company. By the listing's account, what the connector exposes is the same prediction market data that underlies Lukka's commercial products.

**Access.** The connector is read-only.

**What can be requested.** A user can ask for markets on a topic, for a specific event or for a price history. The structured results contain:

- events together with their outcomes
- current and latest pricing, with bid/ask quotes
- open interest
- traded volume and trade counts over 1-hour and 24-hour windows
- OHLC (open, high, low, close) price history for each outcome

**Tools.** Twelve tools are listed. Eleven carry the prefix `prediction-markets___`, and the last one does not:

```
prediction-markets___GetExchanges
prediction-markets___GetMarketNews
prediction-markets___GetMarketOverview
prediction-markets___GetMarketRecap
prediction-markets___GetOpenInterest
prediction-markets___GetPMCSstats
prediction-markets___GetPredictionMarketTotalVolume
prediction-markets___GetPredictionMarkets
prediction-markets___GetPredictionMarketsTaxonomy
prediction-markets___GetPriceHistory
prediction-markets___GetSimilarMarkets
x_amz_bedrock_agentcore_search
```

The prefix ends in three underscores, which separate it from the rest of each tool's name. The letters PMCS in `prediction-markets___GetPMCSstats` match the abbreviation of the Prediction Market Classification System, under which the connector classifies events.